A few afternoons spent learning a system like Claude Code was, in one professor's opinion, hard to beat as a high-leverage activity for a lab head. His reasoning was that working with agent-based approaches calls for careful design of research questions and interpretation of complex results, and research leaders have deep experience in both. They therefore stand to gain the most, although many say they are too busy to try the tools and are excited for their postdocs to use them. The argument came from Daniel MacArthur of the Garvan Institute, in a Q&A with Anthropic.